**Q: Registry lookup in ai-governance-legal policy-monitor: just approved or not approved?**

It is more fine-grained than a yes or no. When the policy-monitor skill in Anthropic's AI Governance plugin (ai-governance-legal) is given a proposed AI practice to check, one of its six checks is the use case category. For that check it looks up the category in the team's use case registry and finds one of four statuses: approved, conditional, never, or not present.

That registry status goes in the diff table beside the new use case, and the row receives a verdict of 🟢 Covered, 🟡 Gap or 🔴 Conflict. The registry is kept in the plugin's configuration file, `~/.claude/plugins/config/claude-for-legal/ai-governance-legal/CLAUDE.md`.